AI Fluency for Scientists, a beta course on Claude Academy, has learners build three things. One is a workspace where Claude already knows their research, so they stop explaining it. Another is an agent, an AI that works toward a goal on its own, which finds the new papers in their field and reports to them every week. The last is a five-task benchmark that shows whether a new model is better at their own work.